The unified Claude experience brings chat and Cowork together. For a Claude Enterprise organization with customer-managed encryption keys (CMEK), chats in this experience are encrypted with the organization's key on three surfaces: the web, Claude Desktop and the mobile apps. Scheduled tasks in the experience are covered too, specifically each task's name, its instructions and the content of its runs.